A freelance consultant helping a café with its HubSpot account asks exactly what data gets sent for each social post.

The canva-creator skill in Anthropic's small-business plugin stages every calendar row whose path is `Canva (social)` with a `POST` to the HubSpot Social API. The request uses five fields:

- `channel`: the calendar's channel mapped to a HubSpot account ID
- `scheduledAt`: an ISO 8601 datetime, which Claude confirms is in the future before calling
- `content.body`: the caption the owner approved
- `attachments`: the permanent Canva export PNG URL from Stage 3, design generation
- `status`: `SCHEDULED`, never `PUBLISHED`

One request goes out per social row. Email rows are left out of this step, since their copy is handed to the owner inline.